Branching conditions, in the email-sequence skill of Anthropic's Marketing plugin (knowledge-work-plugins repository), are alternate paths through a sequence based on engagement. The skill gives two examples, where CTA means call to action. One reads "If opened email 2 but did not click CTA, send email 2b (softer re-ask) instead of email 3". The other reads "If clicked CTA in email 1, skip email 2 and go directly to email 3".